An interior-design app sends each room to a different AI helper, and the kitchen helper keeps suggesting cabinets that don't fit. The developer logs the session's main feed to a file, but it shows little more than the helper starting, asking permission for a tool, and finishing.

In Claude Managed Agents (beta), that feed at `/v1/sessions/{session_id}/events/stream` is the primary thread. It is a condensed view across all threads. For subagents, the helpers that work under the primary thread's agent, it shows the start and end of their work and blocking events such as tool permission requests, not their full activity.

The detail is in the kitchen helper's own session thread, which is where a specific agent's activity is examined. In Python, this loop finds it:

```python
for thread in client.beta.sessions.threads.list(session.id):
    agent = thread.agent
    label = agent.type if agent.type == "advisor" else agent.name
    print(f"[{label}] {thread.status}")
```